**Worked Example: An Admin's Month on Claude Enterprise**

Suppose a company on Claude Enterprise has an organization spend limit of $20,000. The figure is hypothetical and serves only to show the arithmetic of spend alerts, the notifications that Claude Enterprise sends at set percentage thresholds.

Admins are notified at two points, 75% and 90% of the organization spend limit:

- 75% of $20,000 is $15,000, the first admin notification.
- 90% of $20,000 is $18,000, the second admin notification.

After the $15,000 notice, the admin opens the analytics dashboard to see where the money went. The dashboard can be filtered by the company's SCIM groups (groups synced from an identity system using the SCIM standard), so the admin filters to the engineering group.

Because those engineers work in Claude Code, the admin turns next to the Claude Code tabs. There are two, a usage tab and a value tab. On the value tab the admin reads estimates of productivity lift, cost per commit, and annual value, and weighs them against the spending so far.

An engineer in that group sees alerts on a different schedule. Claude Enterprise notifies users in the app at 75% and again at 95%, so the second user threshold is 95% where the second admin threshold is 90%. On receiving the 95% notice, the engineer requests an increase, which users can do without leaving Claude.